**How to pre-check a connector URL on a Docker Compose MCP tunnel**

Before adding a connector that reaches your MCP server through a Claude Enterprise MCP tunnel, you can walk through the same five points, in the same order, that are used when adding it fails or no tools appear. On a research preview tunnel, these steps need release 3.0.0 or later.

**1. Confirm the client's connection.** The **Ready** label on the tunnel's page in claude.ai says nothing about it. If the tunnel client never connects, run its diagnostic command from the deployment directory:

```bash
docker compose exec tunnel-client /tunnel-client doctor --config /etc/tunnel-client/config.yaml
```

When the container isn't running, get the error from `docker compose logs tunnel-client` and find it among the tunnel client errors. If the `local proxy` check fails, verify that `config/tunnel-client.yaml` sets `proxy.url` to `http://mcp-proxy:8080`, and look up the error from the proxy's logs among the proxy errors.

**2. Confirm the organization.** The tunnel has to be listed under **Tunnels** in the organization where the connector lives.

**3. Confirm the certificate.** No request from Claude goes to a tunnel whose page shows **Needs certificate**.

**4. Compare the subdomain.** Suppose the URL's subdomain is `tickets`. It must match a route in each install, and on Docker Compose it must also be under `servers` in `config/tunnel-client.yaml`. A request for an unknown name doesn't reach the proxy. Resolve a mismatch by correcting the URL or adding the route.

**5. Compare the path.** If your server answers at `/mcp`, the connector URL must include `/mcp`.